**We're moving some traffic to Amazon Bedrock and trying Claude Managed Agents. Will our attribution wrapper carry over unchanged?** *Today it adds `anthropic-user-profile-id` to all Claude API calls.*

Not for either one. That header carries the `uprof_` ID of a user profile, which lets Anthropic tell one end customer's traffic from the rest. Amazon Bedrock expects the user profile ID in the request body instead of the header, so the wrapper needs a separate path for Bedrock calls. A cloud platform also determines which organization holds your user profiles, so check that before creating any.

Claude Managed Agents is different again: its sessions ignore user profile IDs, so sending one there doesn't attribute the session to your end customer.